A comic-shop inventory app lets each store choose its cloud and Claude model, and every request sets a reasoning token allowance. The developer needs an allow-list.

That allowance is extended thinking, a deprecated legacy feature. Five model IDs support it: `claude-mythos-preview`, `claude-haiku-4-5-20251001`, `claude-opus-4-5-20251101`, `claude-opus-4-6` and `claude-sonnet-4-6`. The two 4.6 models are marked deprecated. Messages API coverage differs by platform:

- **Claude API:** all five models.
- **Amazon Bedrock and Microsoft Foundry (hosted on Azure):** Claude Haiku 4.5 only.
- **Amazon Bedrock (bedrock-runtime), Claude Platform on AWS, Claude Models on Google Cloud (Anthropic managed and Google managed) and Microsoft Foundry (hosted on Anthropic):** Claude Opus 4.5 and Claude Haiku 4.5, plus Claude Opus 4.6 and Claude Sonnet 4.6 as deprecated.

The allow-list must check model and platform together. Claude 4.7 and later models return a 400 error.